Kwame reviews by hand every add-on that staff at his agency want to load into Claude, and the queue is two weeks long. He would like a first check to happen automatically.

Claude Desktop on 3P (third-party mode) provides the boolean key `skillScanningEnabled`, available since version 3.1623.0. When on, it runs a security scan on each skill or plugin that a user creates or uploads, before it can be used. Any that fail are blocked. One judged possibly unsafe becomes usable with a caution.

Kwame notes three things before setting it to `true`. How well the scan catches unsafe skills and plugins depends on the organization's model. Scan tokens count toward the user's usage and token limit. And the scan has gaps: plugins from marketplaces, anything saved before the key was turned on, and skills in `.claude/skills` folders are among the items not scanned.